A fitness app company ran a pilot in which Claude queried an internal workout library. The pilot is over, and the developer's plan is to switch off the containers and move on.

Switching them off is only a third of the job. Decommissioning one of the MCP tunnels on Claude Platform (research preview) takes three steps in order.

First, stop the tunnel stack, with `helm uninstall mcp-tunnel -n mcp-tunnel` on Helm or `docker compose down` on Docker Compose. Second, archive the tunnel from the **MCP tunnels** list in the Claude Console, which invalidates the tunnel token and detaches the domain. Third, remove the stored credentials: the Kubernetes Secrets in a Helm deployment, or the `data/` directory in a Compose deployment. Skipping the last two steps would leave the token unrevoked and the credentials in storage.